**Not on Claude Enterprise? Slack settings can't be managed by API**

An organization outside Claude Enterprise has no way to call the endpoints that configure Claude's Slack channels and workspaces, because they are reserved for Enterprise organizations. Inside Enterprise there is a second distinction. Where a restricted compliance configuration is in place (zero data retention is an example), `GET` and `DELETE` are the only methods allowed. These endpoints make up the Claude Tag API, which is still in beta.